**Why conversations don't follow a user to a second computer**

Someone who opens the Claude add-in in Office on another device or in another browser will not find their earlier chats, uploaded skills, connector registrations, or sign-in there. Only a skill saved to the user's Claude account carries over. This is how Claude for M365 works: its data is kept per device, nothing else syncs, and Anthropic holds no backup copy of it.